Claude Academy's travel comparison example shows the spreadsheet that the Claude app builds for five destinations: Lisbon, Reykjavik, Dubrovnik, Kyoto and Oaxaca. Each destination is a column with a small thumbnail image at the top. The rows are grouped into Travel Logistics (flight times, costs, June weather, ideal trip duration), Experience Ratings, Best For (family-friendliness and couples appeal), Budget Analysis (hotel per night, daily expenses and an automatically calculated 7-day total), Key Highlights and Official Links to tourism websites.